A support team lead wants to know what three teammates spent using Claude in Slack. He copied their claude.ai user IDs into his cost request and the numbers he expected didn't come back.

The ID type is wrong. On the Claude API's beta Get Cost By Dimension endpoint, the `claude_tag_user_ids[]` filter selects Claude Tag (Claude in Slack) usage by Slack user ID, such as `U0123ABCDEF`, not by claude.ai user ID.

```
GET /v1/organizations/analytics/cost?starting_at=2026-06-01T00:00:00Z&claude_tag_user_ids[]=U0123ABCDEF&group_by[]=claude_tag_user_id
```

He repeats the filter once per teammate, and `group_by[]=claude_tag_user_id` breaks out per-user values. Two kinds of usage never match: usage that is not Claude Tag, and Claude Tag usage that isn't attributed to a single user.